Forty expense reports wait for Daniel at the end of the month. He handles approvals for a small architecture firm through a chat assistant, typing "next one," "approve," and "go back to the hotel receipt" while he ticks off finished items on a paper list beside the keyboard.

Work that examines items one by one is a multi-step workflow, and MCP Apps are a good fit for it. With MCP Apps, a Model Context Protocol (MCP) server returns an interactive HTML interface that appears in the conversation. The app provides navigation controls for moving between reports, action buttons for decisions, and state that persists across interactions, which takes over the job of Daniel's paper list. Reviewing code changes and triaging issues follow the same pattern.

The firm's developer adds the interface to the expense server as a UI resource. Daniel needs a client that supports MCP Apps, as host support varies.